**The community tier of Claude Code marketplaces**

The community tier is one of three tiers of Claude Code plugin marketplaces, alongside official and third-party. It consists of three marketplace names:

* `claude-community`
* `claude-plugins-community`
* `healthcare`

Claude Code accepts these names for marketplaces sourced from `github.com/anthropics/` repositories. A plugin from a community marketplace should still be reviewed before you install it.